**Q: If I pick quick start in product-legal, I assume I'd have to reinstall to configure the rest. Correct?**

A: No reinstall is needed. On the quick start path, the cold-start-interview skill in Anthropic's claude-for-legal product-legal plugin tells Claude to ask only Part 0 (role, practice setting, integrations) and your product area. The configuration is written with `[DEFAULT]` markers on everything else, including launch review framework, risk calibration and marketing claims posture. You can run the whole interview later, or redo a single part:

```
/product-legal:cold-start-interview --full
/product-legal:cold-start-interview --redo <section>
```

The closing message of the quick path adds that when a skill's output feels off, the cause is usually a default you should tune.